Anthropic's Product Marketing team uses Skills and Projects to create launch briefs. In its January 26, 2026 article on how its marketers build with Claude, Anthropic reported that this saves 5-10 hours per launch. Product Marketing was listed together with the Influencer, Customer, Digital and Partner Marketing teams as examples of groups finding results similar to those of growth marketer Austin Lau.